The **Ask Claude** button opens the panel where administrators question Claude in the Claude for Government admin portal. It sits at the top of two views: the organization admin view and the tenant view. An administrator who doesn't see the button should contact their Anthropic representative, and the same contact handles a request to turn Ask Claude off for the agency.